A passkey approval in the Versine app is the gate that money must pass before it leaves a user's account, according to the plugin's marketplace listing. Up to that point, Claude working through the Versine plugin can prepare things: it can check how much is in the account and what happened recently, look up a contact, and write up a payment or a request for the user to review.